**Q: Which config key relocates `~/.claude/` for 3P? Or does turning on the Enterprise migration split it?**

Neither option exists. No configuration key moves `~/.claude/`, `~/.claude.json`, or `~/Claude/`. Turning on the migration to Claude Enterprise makes standard Claude Desktop also copy the data that the migration covers, but those three locations remain shared between standard Claude Desktop and Claude Desktop on third-party (3P).

All three are in the user's home directory, so each OS user account has its own. For `~/Claude/`, a user can pick a separate folder for 3P by hand, under **Settings > Desktop app**, by clicking **Change** next to **Storage folder**.